`commit_sha` and `ref` identify what a Claude Plugins API plugin marketplace validation report examined. For an uploaded archive, `ref` is null. Its `commit_sha` is the commit recorded in the archive's comment, as a Git host's download writes it, which is not verified, or null if none exists. For a repository, `commit_sha` is the commit that was read and `ref` is the branch read by name. `ref` is null when the default branch was read because no branch was named or set, and for a request by commit SHA. The API serves Claude Enterprise organizations without HIPAA readiness enabled.